**When a new email shows up in the Claude Agent SDK email-agent demo, what calls my TypeScript listener? Do I have to poll for messages myself?**

You don't call it yourself. A component called the ListenersManager does the dispatching. The sequence in the email-agent demo (`anthropics/claude-agent-sdk-demos`) goes like this:

1. A new email fires an `email_received` event to the ListenersManager.
2. The ListenersManager finds the listeners that match.
3. It invokes each matching listener as `handler(email, context)`, where `context` is the `ListenerContext` holding email operations and `callAgent()`.
4. Your TypeScript code runs and returns its result to the ListenersManager.
5. The ListenersManager logs the execution.

Your part is step 4: the body of the handler, which can label, star or otherwise act on the email.